**Q: Our primary owner already issued an Analytics API key in claude.ai. Is that also the credential I'd use to fetch audit records for Claude?**

A: Plan on a separate setup. On Claude Platform, audit and compliance data is served by the Compliance API, which you have to set up and which uses key types of its own.

The Analytics API key you hold is an Enterprise Admin API key with the `read:analytics` scope. It calls the Claude Enterprise Analytics API, which reports engagement, adoption, and cost data, and it also works with the Usage and Cost Analytics API. Those two APIs cover reporting on use and spend, while audit data is the Compliance API's job. Setup instructions are at https://platform.claude.com/docs/en/manage-claude/compliance-api-access.